**Prompts for reviewing a chosen file or section**

"Simplify this component" and "refine the recently changed functions for clarity" are the kinds of requests a user can make when a specific file or code section needs review. Both examples come from the usage instructions of a plugin in the Claude plugin marketplace on claude.com, where direct requests are presented as an option alongside the agent's proactive handling of recent edits. The agent that responds to these prompts is Code Simplifier.